A video-production company has an agent that queues renders in editing software. It can't use compaction, so it removes old screen captures, and the developer is writing code to hunt down the reasoning blocks this breaks.

The Claude API can do that work. With the computer use tool on a model with preserved thinking, pruning a screenshot invalidates later thinking blocks. Three settings make the API drop them: send the beta header `thinking-binding-controls-2026-08-01`, set `thinking.type` to `"adaptive"`, and set `thinking.block_binding.prefix_mismatch_behavior` to `"drop_block"`. The request body includes:

```json
{
  "thinking": {
    "type": "adaptive",
    "block_binding": {
      "prefix_mismatch_behavior": "drop_block"
    }
  }
}
```

She must send the header and these settings on the first pruned request and on every request after it. Claude, on such a model, continues without the dropped reasoning, which can raise output token use.